A millwright handed a ranked list of likely causes for a noisy spindle has a fair objection: why believe the ranking without seeing what it rests on? The citation rule in the breakdown-diagnosis skill of Anthropic's Claude for Manufacturing plugin is written for that objection. A candidate cause, meaning a possible explanation for the failure, must carry the specific evidence behind it, and that evidence includes the specific prior work order numbers. Every candidate is covered by the rule, not only the top one. The stated reason is that the technician can then read what was actually done last time rather than taking a ranked list on trust. If an earlier work order on that machine records a replaced bearing, its number appears beside the candidate, and the millwright can open that record and read the close-out note.